**Briefing: what the SonarQube plugin contains and what it examines**

**What is it, and who makes it?**
SonarQube is SonarSource's plugin in the Claude plugin marketplace. It is designed to enforce SonarQube code quality and security automatically within the agent coding loop.

**What comes in the package?**
Six parts are included. They are the SonarQube CLI, an MCP Server (MCP stands for Model Context Protocol), skills, hooks, slash commands and secrets scanning.

**What kinds of problem does it look for?**
Its coverage takes in code smells, duplication, complexity, SAST and secrets detection. A code smell is a pattern that signals code which is hard to maintain, and SAST stands for static application security testing, which examines code for security weaknesses without running it.

**How many languages are covered?**
That coverage extends across 40+ languages.

**Is the analysis done by AI?**
Partly, according to SonarSource's listing. The listing describes SonarQube's analysis as multi-layered: it is built on deterministic verification, in which a check gives a repeatable result, and AI-powered capabilities complement that base.

**Why does SonarSource build it that way?**
The listing says that this multi-layered approach allows Sonar to enforce organizational standards "consistently, repeatedly, and automatically."